**I'm in-house counsel. Am I right that I don't have to set up a separate matter before using `/ip-legal:cease-desist`?**

Yes, by default. In the cease-desist skill of the ip-legal plugin (Anthropic's claude-for-legal repository), Claude checks `## Matter workspaces` in the practice-level `CLAUDE.md`. For in-house users, `Enabled` is `✗` by default, so the skill skips the matter machinery and works from practice-level context. If workspaces are enabled and no matter is active, the skill has Claude ask: "Which matter is this for? Run `/ip-legal:matter-workspace switch <slug>` or say `practice-level`." You either switch to a matter or continue at the practice level.